Whether a script mentions `.charts` is recorded by Claude for M365 for Office.js scripts that Claude asks to run in the Excel add-in's chat, and some scripts the user declines are covered too. When a tool call fails in any of the add-ins, two more values are kept if the error reports them: an Office API error code (an entry from a fixed list, or `other`) and whether a chart object raised the error. Neither the script nor the error text is stored in these fields, which belong to the add-in's diagnostic traces.